`claude.trackingSwitchedOn` is a value that Claude for Word, part of Claude for M365, writes into a document. When the add-in applies a batch of suggestions as tracked changes in a document with Track Changes off, it stores a random identifier under this name, turns Track Changes on for those writes, and removes the value once Track Changes is back off. Local storage keeps a copy with the start time and the document's path or URL if it has one. A copy that outlasts the batch stays, with no time limit, until the pane opens in a document holding the same identifier or a later batch replaces it.